**`/crm/v3/objects/{type}` in the HubSpot CRM API**

`/crm/v3/objects/{type}` is the base path of HubSpot's v3 object CRUD endpoints (create, read, update, delete). According to the hubspot-api skill reference in Anthropic's claude-tag-plugins repository, these endpoints have the same shape for `contacts`, `companies`, `deals`, `tickets`, `products`, `line_items`, `quotes`, `calls`, `emails`, `meetings`, `notes`, `tasks`, `communications`, `feedback_submissions`, `leads`, `goals`, `orders` and `carts`. Custom objects follow the same shape too, and they are written as `2-<n>` or `p_<name>`.

```
GET /crm/v3/objects/contacts
GET /crm/v3/objects/carts
```